Operating accurately on Excel workbooks of any size depends on collecting precisely the right information for the task at hand. Crunched, an AI Excel analyst for finance and consulting power users, built a context searching and management system for that purpose, and it did so before Claude Sonnet 4.5. According to Anthropic's case study, this system is what chiefly differentiates Crunched.